**Covered Models under the Claude Enterprise HIPAA configuration**

Covered Models, such as Claude Fable 5, are the models that need 30-day data retention. In a Claude Enterprise organization with the HIPAA configuration applied, which brings local Claude Code and Cowork sessions under Anthropic's Business Associate Agreement (BAA), they are available in those sessions and covered by the BAA. There is one limit. While the organization has zero data retention (ZDR) for Claude Code, Covered Models are not available in Claude Code unless Anthropic has expressly authorized it for that organization.